A data analyst at a bike-rental company wants a short Python script that opens a webpage and reports what it says. She would like the smallest complete program before adding anything else.

The browser toolset in the Anthropic Python SDK (beta) does this with a provider's driver, the component that operates the browser. The package `example_browser_provider` and class `ExampleBrowser` below are made up, so she substitutes a real provider's names and follows its setup docs.

```python
from anthropic import Anthropic
from example_browser_provider import ExampleBrowser  # made-up provider

client = Anthropic()
with ExampleBrowser() as browser:
    runner = client.beta.messages.tool_runner(
        model="claude-opus-5-6",
        max_tokens=1024,
        tools=[browser],
        messages=[
            {"role": "user", "content": "Open example.com and tell me its heading."}
        ],
    )
    for message in runner:
        print(message)
```

The tool runner runs the agentic loop, and iterating over it yields the messages. The `with` block takes care of closing the driver, which the runner never does. This client calls the Claude API.